**`inputResponses` in an MCP `tools/call` retry**

`inputResponses` is the parameter in which a Model Context Protocol (MCP) client returns the input a server requested with an `input_required` result. Under version 2026-07-28, the client retries `tools/call` with the tool's `name` and `arguments`, adds `inputResponses`, and includes `requestState` if the server provided it. The retry's JSON-RPC `id` MUST differ from the initial request's, so `3` follows `2` here. The required `_meta` fields are omitted for brevity:

```json
{
  "jsonrpc": "2.0",
  "id": 3,
  "method": "tools/call",
  "params": {
    "name": "get_weather",
    "arguments": { "location": "New York" },
    "inputResponses": {
      "github_login": {
        "action": "accept",
        "content": { "name": "octocat" }
      }
    },
    "requestState": "eyJsb2NhdGlvbiI6Ik5ldyBZb3JrIn0..."
  }
}
```